**Code review: a shared thinking fragment reused on the wrong surfaces**

The pull request stores one JSON fragment and merges it into every call that our backend makes to Claude:

```json
{"thinking": {"type": "adaptive"}}
```

The value `"adaptive"` selects adaptive thinking, in which Claude determines whether to think and how much. Comments follow for each of the three call sites.

**Messages API call to Claude Opus 5.5: approved.** The type is valid here. It is also optional, because Claude Opus 5.5 uses adaptive thinking when a request has no `thinking` field at all. Please don't swap in `"disabled"` or `"enabled"` later, since Claude Opus 5.5 answers both with a 400 error.

**Call through OpenAI SDK compatibility: change required.** This endpoint rejects the fragment. A thinking type of `"adaptive"` comes back as a 400 error there, even though the Messages API accepts the same value. Take the fragment out of this code path, and check Anthropic's OpenAI SDK compatibility page for the values that work. If this feature has to request adaptive thinking explicitly, move it to the Messages API.

**Agent definition for Claude Managed Agents: change required.** An agent has no `thinking` field, so the fragment has nothing to attach to. Managed Agents sets the thinking configuration on its own, and our code has no part in choosing it. Delete the merge step for agents.

**Requested fix.** Rename the constant so that it is clearly specific to the Messages API, and apply it only in that client. Add a test asserting that the OpenAI-compatible request never carries `"adaptive"` and that the agent definition contains no `thinking` key.